**Renaming and upgrading: two tool fixes for any move to Claude Sonnet 5.6**

A new name is the remedy if the API rejects one of your MCP servers after the switch to Claude Sonnet 5.6. An upgrade is the remedy if your agent still runs an older version of the computer use tool, and the destination is the computer use toolset. Neither fix depends on the previous model; Messages API code from any Sonnet or Haiku starting point should be checked for both.